Aisha, a designer, uploaded a small add-on of her own that formats color palettes. It works in her usual conversations with Claude, but it is missing in chats she starts with the ghost icon, while the company's brand add-on works fine there.

This is how plugins behave in incognito chats in Claude Desktop on third-party platforms (3P), a feature of version 20.10192.0 or later that an administrator turns on with `incognitoChatsEnabled`. Plugins that the user uploaded don't load, and neither do plugins installed from a marketplace that isn't the organization's. The organization's plugins load, and so do plugins from its marketplaces.

To use her palette plugin, Aisha starts a regular conversation instead of choosing **Use incognito**. The organization's plugins that do load act as they would elsewhere: their hooks receive prompts and tool results, as in any chat.